An infrastructure engineer at a video-streaming service halted a log-rotation agent and saw its status reach `paused`. He is about to close the incident, yet the cluster's graphs still show activity from the machines where sessions run.

On a self-hosted Claude Managed Agents server, `paused` is a narrower statement than "everything has stopped." It reflects only what the server has recorded about the agent's own sessions. Some work can carry on regardless, and a pause can't stop a compromised sandbox.

The engineer therefore looks at the infrastructure directly and checks which containers or pods are still running. Listing the agent's sessions with `client.beta.sessions.list(agent_id=agent.id, include_archived=True)` in the Python SDK gives him session and environment IDs to work from. If a sandbox survived the pause, he may need to stop it himself.